Tom recruits clients for a two-person design agency and has never edited a settings file by hand. A friend suggested connecting Claude to his Apollo.io account, and Tom worries that he will have to set up a server himself and paste entries into a configuration he doesn't understand.

The Apollo plugin for Claude Code and Cowork removes that step. The plugin runs on the Apollo MCP Server, which Apollo.io built, and installing the plugin configures that server automatically. The plugin's README calls this a one-click integration: there is no manual server setup and no config file to edit. Two things remain for Tom to do. He installs the plugin in Claude Code or Cowork, and he authenticates with his Apollo account.